A gap in a dashboard trend can come from a record that never got stored even though the page itself went out. When the publish succeeds and the record write afterwards fails, the user has to hear two things: the dashboard was updated, and that day's record is missing, so the trend will show a gap for it until the day is re-run. Reporting both is what the live-dashboard rules of the Claude for Manufacturing plugin require of the skill.